Mei is writing the training handout for new phone agents at a ticketing company. She needs to explain how an agent gets connected to a particular caller's browser, and where the number used for joining comes from.

The company uses the Zoom Cobrowse SDK, which connects agents and customers with a PIN code. In the auto-generated PIN flow, Zoom creates the code:

1. The customer clicks "Start Support Session".
2. Zoom generates a 6-digit PIN, which is displayed to the customer.
3. The customer shares the PIN with the agent.
4. The agent enters the PIN to connect.

The customer page in the Zoom plugin's get-started guide receives the code through a session event:

```javascript
session.on("pincode_updated", (payload) => {
  console.log("PIN Code:", payload.pincode);
});
```

Mei's handout therefore tells agents to ask the caller for the six digits on screen.